A first-time contributor commits a fix to a plugin in Anthropic's financial services repository and notices that a version number she never touched has gone up. Her next three commits leave it alone.

That is the `pre-commit` hook in anthropics/financial-services. Running `check.py` self-installs it with a plain Git setting, with no Husky or Node involved:

```
git config core.hooksPath .githooks
```

The hook patch-bumps the `version` in a plugin's `.claude-plugin/plugin.json`, raising the patch part of the number, so that a branch ends up exactly one patch ahead of `main`. The bump happens once, not per commit, which is why her later commits changed nothing. The reason for the automation is that a plugin's `version` gates update delivery to already-installed users, so people who have the plugin depend on the bump to receive her fix.